Requiring every inference request through an Anthropic Workspace to name one particular user profile is done by attaching that profile to the Workspace; the API then refuses requests that give another profile or none at all. The attachment is permanent: Terraform fails any plan that swaps or removes it, and deleting the profile is blocked until all Workspaces holding it are archived. The Anthropic Terraform provider sets this through `user_profile_id` on the `anthropic_workspace` resource.